**Q: How do I exempt one repo from our org-wide Claude Approvals policy?**

Edit the organization policy in its config repository, not in the repository you want to exempt. Add this entry to the `paths` of every organization rule, with your repository in place of `<repository>`:

```yaml
"!org:<repository>/**"
```

The entry goes in each rule, not just one. Claude Approvals is the GitHub check that reports who still has to approve a pull request, and this exclusion comes up in two situations. One is keeping Approvals on while stopping the check from blocking, alongside `mode: observe` in the repository's own policy files. The other is turning Approvals off for one repository without an Owner or Claude Ship admin, alongside deleting every policy file from its default branch.